**How `[Pasted text #N]` content is marked for Claude**

`[Pasted text #N]` is the placeholder that Claude Code shows for a collapsed large paste. On submit, the content behind each such placeholder reaches Claude marked as text that you pasted from somewhere else, as opposed to text that you typed. The marking is not guaranteed: pastes can reach Claude unmarked, for example in your first session after an install of Claude Code.